**Q: I added my connector from the Connectors Directory, but my MCP server is also in Claude Code through a plugin. I assumed the directory version takes priority. Doesn't it?**

It's the reverse. When Claude Code has another entry for the same server, such as one from a plugin or an administrator, it uses that entry in place of the directory connector. Remove or disable every other entry before you test file transfers, an experimental feature that needs the connector added from your listing.

Run `/mcp` at the Claude Code prompt to find an entry or turn it off. It lists a replaced connector as hidden. For an entry that you added yourself, run `claude mcp remove` with the entry's name in your terminal.